Users who see a permission prompt in Claude Code are looking at the prompt as Claude Code renders it, whichever mods are loaded. Content shown directly above that prompt in the terminal, however, may come from a mod, a plugin whose code executes inside Claude Code. From v2.1.333 onward, mods can draw in that spot by using the `Ask` render site.